**Q: What's the meetings example for product teams?**

A: On Anthropic's Claude product overview page it is titled "Keep up with meetings all day" and tagged 8:00 AM, Product. The page describes Claude reading each meeting transcript, pulling action items and owners into one list, posting that list for the team in Slack, and following up on open items before the next meeting on Google Calendar. The sample prompt asks Claude to remind owners two days before the next meeting if their item is still open. In the demo, labeled "Opus High," Claude first splits decisions from action items, checks the week's meetings in Google Calendar (next team sync Thursday), and posts the running list to #product-team.